**`telemetry_destinations().list` and `telemetry_destinations().delete` in the Anthropic Rust SDK**

`client.organization().telemetry_destinations().list(TelemetryDestinationListParams)` in the Anthropic Rust SDK calls `GET /v1/organizations/telemetry_destinations`, and awaiting it produces `Page<TelemetryDestination>`, a page of the organization's telemetry destinations. On the same resource, `delete(TelemetryDestinationDeleteParams)` calls `DELETE /v1/organizations/telemetry_destinations/{destination_id}` for a single destination. What the delete call returns is a separate type, `DeletedTelemetryDestination`.

```rust
// params: TelemetryDestinationListParams
client.organization().telemetry_destinations().list(params).await
```